The LSEG Financial Analytics Plugin is a partner-built plugin kept in Anthropic's anthropics/financial-services GitHub repository, in the folder `plugins/partner-built/lseg`. It works with LSEG financial data and analytics, and it is used for five broad kinds of work: pricing bonds, analyzing yield curves, evaluating foreign exchange (FX) carry trades, valuing options and building macro dashboards.